**Which instruction files from my repos does a cloud thread read at startup in a Claude Code project with multiple repositories? Just the first repo's?**

It reads them from every repository in the project. In Claude Code Projects (public beta), a cloud thread loads these from each repository's root when the thread starts:

- `CLAUDE.md`
- `.claude/CLAUDE.md`
- `.claude/rules/`

There is one exception: path-specific rules don't load at the start. This startup loading covers repositories added to the project. A repository that a thread adds to itself partway through a task wasn't cloned yet when the thread began, so its `CLAUDE.md` wasn't available at that point.